An integration engineer at a logistics firm, Marcus, has a client that signs in fine to one vendor's tool server and crashes on another's. The second vendor's 401 response gives no pointer to any metadata, and his code throws an error on the missing value.

The missing value is a case that the Model Context Protocol (MCP) specification, version 2026-07-28, plans for. MCP servers must offer one of two discovery mechanisms, and putting `resource_metadata` in the `WWW-Authenticate` header is only one of them. When the 401 lacks `resource_metadata`, the MCP client falls back to probing well-known URIs on the MCP server, which are predictable paths beginning with `/.well-known/oauth-protected-resource`. The goal is the same document: the protected resource metadata that names the authorization server. Because clients must support both mechanisms, Marcus should replace the error with this fallback, trying the endpoint's sub-path before the root.